Having disconnected every customer by hand in the Claude Console, the maintainer of an HR policy chatbot asks what remains before the product can charge anyone, now that its billing identity is archived.

For Linked billing (beta, Claude API), that identity is the operator service account. With customers unlinked, the remaining steps are:

1. Create another service account and its federation rule, which lets the back end call the Claude API as that account. It must be a member of the app's default workspace.
2. On the app's **Client authentication** tab, click **Change** under **Operator service account**, select the new account, and click **Change service account**.
3. Authenticate the back end as the new account and wait a few minutes.
4. Have each customer link again with their existing user profile. This takes someone with the Admin or Billing role.
5. Replace the stored connection ID and OAuth tokens with the new ones.